Claude Fable 5.2 understood the intent behind every prompt it was given, according to an unnamed customer quoted on Anthropic's AI agents solutions page. "The model is in my head," the customer said, adding that they had not once needed to say "No, I meant…". The customer also reported that projects pushed along for weeks with other models were finished and approved by teammates in a few days, and that human code reviewers had less to say.